`allowedPluginMarketplaces` is a managed configuration key that Claude Desktop v1.17377.1 (2026-06-30) added for third-party (3P) deployments; release notes from July 2026 labeled it beta. Git repositories configured in the key appeared under the Organization tab of the plugin Directory. The same release updated the Directory to show admin-configured marketplaces in that tab and to refresh them automatically when the repository behind a marketplace was updated.